On the VM for an aquarium's feeding-schedule assistant there is no `/data` directory, so a developer "fixes" the certificate paths in the proxy settings to match the host.

Those paths were right. For MCP tunnels on Claude Platform (research preview), the Docker Compose stack mounts `./data` read-only at `/data` inside the `mcp-proxy` container, and mounts the config read-only at `/etc/mcp-gateway/config.yaml`. The paths describe the container's view. Regenerate the file:

```bash
cat > config/mcp-proxy.yaml <<EOF
listen_addr: ":8080"
log_level: info
tunnel_domain: ${TUNNEL_DOMAIN}
tls:
  cert_file: /data/tls.crt
  key_file: /data/tls.key
routes:
  echo: http://hello-mcp:9000
EOF
```

`TUNNEL_DOMAIN` must already be exported, as its value is substituted into the file. This version is the manual flow's; the programmatic-access example also has `shutdown_timeout: 30s`. The `echo` route points at the sample MCP server and can be swapped for your own.